A university administrator is ending a pilot in which Claude coordinated research work inside projects. She worries that switching it off will erase projects or halt a weekly scheduled report.

In Claude Desktop on third-party (3P), she turns the `projectCoordinatorEnabled` key off again. That key controls project chats, where Claude starts a thread for each piece of work. Users keep their projects and tasks. The project chat becomes read-only and shows **Project chats are turned off**, and a thread that is already at work goes on. The project's scheduled tasks keep running as well, so the weekly report continues. If she wanted it to end, she could set `scheduledTasksEnabled` to `false`, but that key stops all scheduled tasks, not only those of one project.